A bootcamp student named Tobias keeps a sticky note on his monitor where he tries to track how much freedom he last gave Claude Code. He also assumes that he must learn a separate command for each level.

Neither the note nor the memorizing is needed. The levels are Claude Code's permission modes, which define what Claude may run without stopping to ask. Pressing shift-tab cycles through the everyday ones: manual, accept edits, plan and auto. The status bar at the bottom always shows the mode that is currently active, so a glance down tells Tobias exactly what Claude is allowed to do. Claude Code has six modes in total; the other two, Don't ask and Bypass permissions, are not among those everyday four.